While planning an eval for a meeting-notes summarizer on the Claude API, a developer settles on 50 test cases and figures she will pick the number of repeat runs later, depending on leftover budget.

Those decisions belong together. The case count n and the rep count R (runs per case) are two knobs on the same dial, since both set the noise floor, the half-width of the paired-difference 95% confidence interval. For a pass rate the floor is roughly `1/sqrt(n·R)`, so it depends on their product. By that estimate, 50 cases × 4 reps and 100 cases × 2 reps both give about ±7 points.

She should budget cases and reps at the moment the set is sized. That means naming the smallest gain she would ship on, then choosing n and R together so that the noise floor stays below it.